If an application must switch thinking off in its Claude API requests, some models are ruled out. Claude Opus 5.6 (`claude-opus-5-6`), Claude Opus 5.5 (`claude-opus-5-5`), and Claude Sonnet 5.6 (`claude-sonnet-5-6`) can't disable it. Neither can Claude Fable 5, 5.1, and 5.2 (`claude-fable-5`, `claude-fable-5-1`, `claude-fable-5-2`) or Claude Mythos 5, 5.1, and 5.2 (`claude-mythos-5`, `claude-mythos-5-1`, `claude-mythos-5-2`). These form the "always on" group, and the mode they run in is adaptive thinking, where the model chooses when to think and how much.